Several Claude agents work together on tender summaries at a construction-bidding service, and they finish too slowly. One engineer proposes making them think less; another proposes showing them a clock.

Both are levers on Claude Platform, and Anthropic compared them for Claude Opus 5.5. The clock approach has two changes: say that time matters, and show the elapsed time on every request. At `medium` effort, these cut a single agent's time by 47% on the median DRACO research task, for a 4.1-point lower average score. Lowering effort to `low` saved more time and cost than the two changes did, and it lost more score.

For working code that applies both time changes to a team of agents, see the Claude Cookbook recipe "Multi-agent teams under latency pressure and budgets": https://github.com/anthropics/claude-cookbooks/blob/main/patterns/agents/latency_multi_agent.ipynb. Check the score on real tenders before adopting either lever.